The `x-api-key` header, familiar from other Claude Admin API examples, has no use on the endpoints for Workload Identity Federation (WIF) service accounts, federation issuers, and federation rules. Those endpoints sit under `https://api.anthropic.com/v1/organizations/` and do not accept Admin API keys. Each request to them carries two things instead: the API version header, and an OAuth access token that has the `org:admin` scope, sent as a bearer token.